**Wedding toasts that wander off topic**

A wedding planning app built on Claude offers a speech writer and a clip creator. Couples request a toast, then direct changes to any paragraph, and the developer notices that some have steered the text into cover letters and travel plans. In the clip creator, people describe any scene and receive a video of it. The developer had filed both under "wedding features."

On Claude Platform, what end customers can do determines whether an offering is promptable or non-promptable. An open-ended drafting tool is a typical promptable offering: end customers request a document, direct edits to any part of it, and get text on any subject they steer it to. A video generator is promptable as well, since end customers describe any scene and get a video of whatever they described. Both features behave like these examples, so the developer classifies each as promptable.